# Flashcards: Workers, Hosts, and Status for Self-Hosted Memory

These cards cover memory stores in Claude Managed Agents sessions that run in self-hosted sandboxes. A memory store keeps an agent's memories, and the worker is the process on your side that downloads stores into the sandbox.

**Front:** A host has `ant` CLI 1.32 installed. Is it suitable for mounting memory stores?
**Back:** No. The `ant` CLI must be version 1.33.0 or later.

**Front:** Which SDK class is the alternative to the CLI worker, and in which languages?
**Back:** `EnvironmentWorker`, from the Python, TypeScript, or Go SDK.

**Front:** Can the worker mount memory on a Windows host?
**Back:** Windows hosts are not supported. Opening memory files requires `O_NOFOLLOW`, so a POSIX filesystem is needed.

**Front:** A Mac never received its `/mnt/memory` setup. What does the session show?
**Back:** It stays idle and emits no error event. Behind that, the worker could not create the store's directory and failed the work item, the job it had claimed for the session.

**Front:** What is the release status, and which header applies?
**Back:** Beta on the Claude API, with the beta header `managed-agents-2026-04-01`.

**Front:** Is the feature eligible for zero data retention (ZDR)?
**Back:** It is not, except for self-hosted Managed Agents under Legacy ZDR.

**Front:** How long does a session transcript last?
**Back:** Until you delete it, because sessions are stateful resources.